**Chaining workflow: definition**

A chaining workflow is a pattern for building applications with the Claude API. It takes one large, complex task and breaks it into smaller subtasks that run one after another. Each step is narrow in scope and builds on the steps before it, so Claude is never asked to do the whole job at once. A developer producing a short video, for instance, might have Claude select a topic in one request, research that topic in the next request, and write a script in a third.